Saying "Hello, Claude" to `anthropic.claude-opus-5-5` over plain HTTP, with AWS credentials and without the SDK, takes one signed cURL command to Claude in Amazon Bedrock. Note that `us-east-1` appears twice, once in the hostname and once in the signing string.

```bash
curl https://bedrock-mantle.us-east-1.api.aws/anthropic/v1/messages \
  --aws-sigv4 "aws:amz:us-east-1:bedrock-mantle" \
  -u "$AWS_ACCESS_KEY_ID:$AWS_SECRET_ACCESS_KEY" \
  -H "x-amz-security-token: $AWS_SESSION_TOKEN" \
  -H "content-type: application/json" \
  -H "anthropic-version: 2026-10-21" \
  -d '{"model": "anthropic.claude-opus-5-5", "max_tokens": 1024, "messages": [{"role": "user", "content": "Hello, Claude"}]}'
```

The key ID and secret go to `-u`, joined by a colon. The option that performs the signing is `--aws-sigv4`, and its value ends in the endpoint name, `bedrock-mantle`.